"We're nowhere near the limit, so why remove anything?" asks the product manager of a hotel revenue agent. The agent looks up competitor room rates all afternoon, and every outdated lookup remains in the conversation.

Fitting within limits is only one reason to prune. Context is a finite resource with diminishing returns, and irrelevant content degrades model focus. Context editing, in beta on the Claude API, selectively clears content from a growing history so the developer actively curates what Claude receives, while also optimizing costs. This Python SDK request enables tool result clearing with default settings:

```python
response = client.beta.messages.create(
    model="claude-opus-5-6",
    max_tokens=4096,
    messages=[{"role": "user", "content": "Check this weekend's hotel rates in Lisbon"}],
    tools=[{"type": "web_search_20250305", "name": "web_search"}],
    betas=["context-management-2025-06-27"],
    context_management={"edits": [{"type": "clear_tool_uses_20250919"}]},
)
```

Once context passes the threshold, the oldest search results are cleared.